Most failed checks on saving a workspace with an Enterprise Frontier Safeguards (in beta) bucket on Amazon S3 are handled by correcting the cause and saving once more. One check is an exception when it fails alone. Your Anthropic account team handles it if the error sits under **Safety Case and Transcript storage**. If it sits under **Sealed Safety Data storage**, go back to **Connect storage** and set up a newly named bucket that has its own key and roles. You can recognize this check by its opening words, "Another organization's External Storage".